**Q: Just checking my understanding before I start. With the Zoom Meeting SDK on Electron, I turn on the raw data module only once I'm in the meeting, and then subscribe to streams, right? What comes after that?**

Yes, that order is right. The meeting-sdk skill in the partner-built Zoom plugin (anthropics/knowledge-work-plugins on GitHub) sets out the Electron raw data pattern in four steps:

1. Enable the raw data module after the meeting join.
2. Subscribe to the relevant streams.
3. Transfer the frames or samples through a controlled IPC/data path, where IPC stands for inter-process communication.
4. Apply backpressure, buffering, and clean shutdown handling.

After subscribing, then, two steps remain: moving the data over a controlled path, and adding backpressure, buffering and clean shutdown handling.